**Q: I'm browsing Anthropic's anthropics/healthcare repo on GitHub and found `00-initialize-intervention.md` inside the clinical trial protocol skill. What is that file for?**

That file, `references/00-initialize-intervention.md` in the clinical-trial-protocol skill, holds the Clinical Trial Initialization Skill. Its job is to start a new clinical trial protocol. It gathers information about the intervention, meaning the device or drug that the trial will study, and then creates a metadata file that every subsequent step of the workflow uses. The wider clinical-trial-protocol skill is a Claude Code skill that generates protocols for medical devices or drugs, and its README warns that the output is a preliminary protocol only, not an official FDA or IRB determination or approval.